A man who owns a small printing business prefers structured, practical education to trial and error, and he asks whether any established program for owners is preparing lessons on using AI. Anthropic announced one such effort with the fall release of Claude for Small Business. It said it was partnering with Goldman Sachs 10,000 Small Businesses, which Anthropic called the widely recognized leader in practical education for small business owners. According to Anthropic, the program has helped more than 19,000 entrepreneurs across the United States grow their businesses and create jobs. Together, the two are creating a new learning series on applied AI for small businesses. Anthropic described the series as being created at the time of the announcement.